An automated essay-grading app has an intermittent bug: sometimes the agent's first command finds no essay. The developer's launcher starts the container and begins downloading the student's file in the background at the same moment, so the two race.

Claude Managed Agents (beta) sets an order for self-hosted sandboxes, which are the ones you launch on your own infrastructure: session-specific files must be staged into the working directory before any tool runs. Anthropic doesn't mount files into these sandboxes, so the timing is up to the launching code.

The spawn script, which the `ant` CLI calls for each claimed session, should work in sequence. It retrieves the session through `GET /v1/sessions/{session_id}`, reads the essay's location from `metadata`, and finishes copying the file into the working directory. Only after that should tools be able to run.